`authorization_check_unavailable` and `workspace_created_incomplete` demand opposite reactions. Both can answer a Claude Admin API Create Workspace request that includes a customer-owned Amazon S3 bucket for Enterprise Frontier Safeguards (EFS, beta). With the first, no workspace was created: wait the number of seconds given in the `Retry-After` header, then send the request again. With the second, the workspace already exists, so the request must not be sent a second time.